**Mismatch error right after adding the partial response**

*So I appended the assistant content from a Claude refusal to my retry, and now I get "does not match the original refused request." Everything else is untouched. I'm guessing the token is burned?*

Hold on to it. In the fallback credit beta, that error can be caused by the appended content itself: the partial response you added may not match, or it may not be accepted. Take the assistant message out and resend the request with the same token, within its 5-minute window.

Should the mismatch persist, look for a field, a message or a beta that differs from the refused request. Either restore it or retry without the token.